From a terminal with her AWS credentials already exported, Ingrid, a cloud administrator at a furniture retailer, wants to remove one wrong note from an agent's memory store. She would rather run a single command than write a program.

Plain curl can call the Delete a Memory endpoint of the Claude API on Amazon Bedrock (beta). The request goes to the host `bedrock.$AWS_REGION.amazonaws.com` and authenticates with AWS SigV4 credentials:

```bash
curl https://bedrock.$AWS_REGION.amazonaws.com/anthropic/v1/memory_stores/$MEMORY_STORE_ID/memories/$MEMORY_ID \
    -X DELETE \
    -H 'anthropic-version: 2026-10-21' \
    -H 'anthropic-beta: managed-agents-2026-04-01' \
    --aws-sigv4 "aws:amz:$AWS_REGION:bedrock" \
    --user "$AWS_ACCESS_KEY_ID:$AWS_SECRET_ACCESS_KEY" \
    -H "x-amz-security-token: $AWS_SESSION_TOKEN"
```

`--aws-sigv4` names the region and `bedrock`, `--user` carries the access key ID and secret access key, and the `x-amz-security-token` header carries the session token. Ingrid sets `MEMORY_STORE_ID` to the store's `memstore_...` ID and `MEMORY_ID` to the note's `mem_...` ID. This command sends no `expected_content_sha256` query parameter, so it deletes the memory unconditionally.